**Worked example: one action from registration to log line**

Suppose that the chat agent in the email-agent demo (anthropics/claude-agent-sdk-demos, Actions Specification v2) offers a button for forwarding a bug report. The agent has created an *instance*, an object that names the template `forward_bugs_to_engineering` and carries parameters such as `emailId`, `priority` and `affectedFeature`. This TypeScript traces it through `ActionsManager`, where `instance` is that object and `context` is the `ActionContext` passed to handlers.

```typescript
const manager = new ActionsManager();
await manager.loadAllTemplates();

manager.getTemplate("forward_bugs_to_engineering"); // config, or undefined
manager.registerInstance(instance);
manager.getInstance(instance.instanceId);           // the instance, or undefined

const result = await manager.executeAction(instance.instanceId, context);
```

`getTemplate()` gives back the config only, as `getAllTemplates()` does for every loaded template. `registerInstance()` files the instance under its `instanceId`.

The last line looks up the instance, follows `instance.templateId` to the template, sends `Executing action: <label>` to `context.log`, and awaits `template.handler(instance.params, context)`. What the handler returns becomes `result`, an `ActionResult` with `success` and `message`.

Now assume that a handler throws an error with the message `timeout`. The exception doesn't reach the caller. `result` becomes `{ success: false, message: "Action failed: timeout" }`, and the same text goes to `context.log` with the `"error"` level.

In both outcomes, the manager appends a JSON line to that day's `YYYY-MM-DD.jsonl` file in `agent/custom_scripts/.logs/actions`. The line holds `timestamp`, `instanceId`, `templateId`, `sessionId`, the complete `params`, `result` and `duration` in milliseconds, and for the thrown case `error` is `"timeout"`. If that write fails, the only trace is a `console.error` message.